A vice president at a private credit fund is moved onto an investment she has never worked on, and she is also expected to keep an eye on how the fund's existing holdings are doing. Anthropic's guide "The AI investment firm" mentions both needs. Private-markets teams, it reports, ask Claude to get them up to speed on a new investment and to track portfolio performance. The guide places these requests under researching the team's archives, where Claude Enterprise connects to internal document search, vendor data and the research management system, and teams get answers that cite multiple sources. The vice president can put both requests to Claude: one to bring her up to speed on the unfamiliar investment, and another to track performance across the portfolio.